`https://identity.anthropic.com/users` showing up in a redirect that came from `auth.claude.com` is expected in the Claude Platform OAuth beta. The app should confirm that this exact value is there, confirm that the returned `state` equals the one it sent, and exchange the `code` (the authorization code) at `https://auth.claude.com/v1/oauth/token`. The query parameter on the callback that carries this URL is `iss`.